**Does Claude Code on Vertex AI only work with a single region like us-east5?**

Specific regions are one of three supported forms. On Google Cloud's Agent Platform (formerly Vertex AI), Claude Code works with global, multi-region, and regional endpoints, and the `CLOUD_ML_REGION` environment variable selects among them. It accepts `global`, a multi-region location such as `eu` or `us`, or a specific region such as `us-east5`.

```bash
export CLOUD_ML_REGION=global     # global endpoint
export CLOUD_ML_REGION=eu         # multi-region location
export CLOUD_ML_REGION=us-east5   # specific region
```

Use one of these values. Claude model availability differs between specific regions, multi-region locations, and global endpoints, so you may have to switch to a supported location or specify a supported model.